**I've run local MCP servers before. If I switch to a remote one in Claude Code, what setup and upkeep falls on me?**

Very little, by Anthropic's description. An MCP server exposes tools and resources to Claude Code, and Anthropic presents remote servers as a lower-maintenance alternative to local ones. You add the vendor's URL to Claude Code, and no manual setup is required. Updates, scaling and availability are handled by the vendor, so you aren't managing server infrastructure. Anthropic made these points on June 18, 2025, when it announced remote MCP server support in Claude Code.